To check from a terminal which directory connectors members of a Claude Enterprise organization are blocked from requesting in claude.ai, one curl command with three headers is enough:

```bash
curl https://api.anthropic.com/v1/organizations/connector_request_blocks \
    -H 'anthropic-version: 2026-10-21' \
    -H 'anthropic-beta: ce-connectors-2026-09-16' \
    -H "Authorization: Bearer $ANTHROPIC_API_KEY"
```

This command calls List Connector Request Blocks in the beta Connectors API. Dropping the `anthropic-beta` line makes it return `404`.